A real-estate listing generator relays Claude's raw streamed events from a Python service to a dashboard. The team wants each record to show why generation ended and how many tokens were used. At present they estimate consumption by counting text chunks, and they have no record of the ending.

The Claude API stream event for this is `message_delta`. It carries message-level updates, including `stop_reason`, the field that says why Claude stopped, and usage information. That makes it the event to watch when tracking token usage in the event sequence.

```python
for event in client.messages.create(
    model="claude-opus-5-6",
    max_tokens=64000,
    messages=[{"role": "user", "content": "Describe a two-bedroom loft"}],
    stream=True,
):
    if event.type == "message_delta":
        print(event)
```

Code that uses the Python SDK's `client.messages.stream()` helper has a simpler route: the SDK assembles usage, so it is read from `get_final_message()`.